**Rewrite the prompt or connect another tool?**

With limited preparation time before a board meeting, a user can either polish the prompt again or open up more material. For decks built with Claude Cowork, adding material is usually the better choice, because the result depends chiefly on what Claude can read. The priorities are the channels holding the quarter's discussions, the folder that contains the finance report, and whichever dashboards need checking.